In the Python SDK, `client.beta.environments.create` takes a `name` and a `config` and returns a Claude Managed Agents (beta) environment whose ID is `environment.id`.

```python
environment = client.beta.environments.create(
    name="python-dev",
    config={
        "type": "cloud",
        "networking": {"type": "limited", "allow_package_managers": True},
    },
)

print(f"Environment ID: {environment.id}")
```

Choose a `name` that is unique and descriptive so environments are easy to tell apart. With these settings, the cloud sandbox reaches package registries and code hosts. Every other host it needs has to be listed in `allowed_hosts`.